**Q: My app already has a custom tool called `screenshot`, and I'm adding Claude's browser use tool to the same request. My router switches on the tool name. How do I tell the two apart?**

Route on two fields instead of one. The browser use toolset (`browser_toolset_20260801`) supplies member tools with names such as `navigate`, `type` and `screenshot`, and a custom tool in the same request may share one of those names. A router that reads only `name` cannot distinguish them.

Every browser member call carries `"toolset_name": "browser"`, so dispatch each `tool_use` block on the pair (`toolset_name`, `name`). A block with `toolset_name` equal to `browser` and `name` equal to `screenshot` belongs to your browser automation. Echo that `toolset_name` on the result you send back for the browser call.